**Q: What goes wrong in oncall-kit's INC-2005?**

INC-2005, a fictional test-fixture thread in Anthropic's On-Call Kit (anthropics/oncall-kit), shows a silent coverage gap in CI (continuous integration). A change to the skip filter on 05-23 over-matched, so some tests stopped running while every pipeline stayed green.

In the made-up scenario, Jordan Lee notices on 2026-05-26 that a pull request is green even though a test broken on purpose never ran. Priya Shah checks the executed-test count, meaning the number of tests that actually ran, and finds that it dropped 9% three days earlier. Priya calls it "a coverage gap, not a failure," traces it to the skip-filter change and reverts that change. At the +58m mark the revert is merged, the count has recovered and the incident is resolved.